On seven platforms, the Claude memory tool has the same support: it is available through the Messages API for all models. Those platforms are the Claude API, Amazon Bedrock, Amazon Bedrock (bedrock-runtime), Claude Platform on AWS, Claude Models on Google Cloud (Anthropic managed), Claude Models on Google Cloud (Google managed) and Microsoft Foundry. The tool itself lets Claude keep information in files that last across conversations, with the developer's application running each file operation that Claude requests.